**Q: I'm new to this, and the sample brand rules in the claude-cookbooks skill look pretty strict. Does any team get more room, and what happens when someone needs to break a rule?**

Marketing gets more room. In the sample REFERENCE.md of the applying-brand-guidelines skill, in Anthropic's claude-cookbooks GitHub repository, the Marketing department of the fictional Acme Corporation can use the full secondary color palette and may include approved imagery. It also follows social-media-specific guidelines when those are applicable.

Anyone who needs an exception to the brand rules submits a request to the brand team, and the request has to come with a business justification.